The `input_json` event in the Claude API Python SDK's stream carries one fragment of tool input in `event.partial_json`. Printing it as it arrives shows fine-grained tool streaming (unbuffered, unvalidated input) live. For the complete input, call `stream.get_final_message()` before the `with` block ends and read `block.input` on `"tool_use"` blocks. Below, `tools` holds definitions with `"eager_input_streaming": True` and `messages` holds the conversation.

```python
with client.messages.stream(
    max_tokens=65536,
    model="claude-opus-5-6",
    tools=tools,
    messages=messages,
) as stream:
    for event in stream:
        if event.type == "input_json":
            print(event.partial_json, end="", flush=True)
    final_message = stream.get_final_message()

for block in final_message.content:
    if block.type == "tool_use":
        print(f"Complete tool input: {block.input}")
```